**What the basic-host interface does**

The basic-host interface, opened at `http://localhost:8080`, is a simple page for testing MCP Apps, the interactive UIs served by Model Context Protocol servers. It comes from the `modelcontextprotocol/ext-apps` repository and lets you select a tool and call it. On that call, the host fetches the UI resource and renders it in a sandboxed iframe. There you can interact with the app and verify that tool calls work correctly.